Helen teaches high-school biology and holds no research post. A colleague mentioned a way to get Claude's answers backed by academic papers, and she suspects that such a thing is meant only for university scientists.

The product is Consensus, a connector that links Claude to peer-reviewed scientific literature, and its intended audience includes her. According to its Claude marketplace listing, Consensus is built for students, researchers, clinicians, educators, and anyone who wants answers grounded in published research. Helen counts as an educator, and the last group is defined only by wanting answers that rest on published studies. She can add Consensus through the "Add to Claude" option on its listing and ask a question in plain language, such as one about a topic in next week's lesson.